**Which sharing-type AWS permissions should stay off the self-hosted Agent Proxy's identity?**

Four kinds of action should be out of its reach. In Claude Code's self-hosted Agent Proxy, the AWS identity that signs sessions' requests (enabled by an `identity: aws_credentials` entry in the secrets file) shouldn't be allowed to:

- set resource policies or object ACLs
- share resources
- export data
- change or bypass S3 Object Lock retention and legal hold settings

These limits matter because, by default, sessions can make the calls that the identity has permission for on the hosts its entry lists, writes included. Put the limits in place before you add the entry.